`prompt_cache.warm` and `prompt_cache.caching_observed` answer different questions in Claude Code's status line JSON (v2.1.251 or later). `warm` tells you whether the cached prefix is still within its TTL, its cache lifetime. It's `false` when the last response reported no cache tokens, even while `caching_observed` is `true`. `caching_observed` tells you whether any response this session reported cache tokens; `false` means prompt caching is off, or your provider or gateway doesn't report it.